**Planning observations across geography, language, device and personalization**

When search or AI-answer observations have to be repeated in a controlled way across geography, language, device and personalization settings, they call for a plan, and that plan has to respect access limitations. The Claude marketplace lists a plugin by Automations.app, AI Search & SERP (SERP being short for search engine results page), with a skill that plans such observations. Its identifier is `ai-search-localized-observation`.